**When a scheduled run skips a connector tool**

A scheduled run in Claude that leaves out one connector tool may be following a built-in limit. The mark that causes it is set by the connector: when a connector flags a tool as one that needs a person, scheduled tasks proceed without it. For example, a weekly status update built on a connected project management app would carry on, minus any tool that the app's connector flagged in this way. This limit on Claude scheduled tasks, a paid-plan feature, was described in a changelog entry from October 22.